Amara is prototyping a recipe assistant and wants a cook to be able to ask for a lentil soup and then say "make it spicier". She knows that the Anthropic API keeps no history, but she is unsure in what order to save and send things.

A multi-turn conversation with Claude, one where later messages build on earlier ones, follows four steps:

1. Send the initial user message, the soup request, to Claude.
2. Take Claude's response and add it to the message list as an assistant message.
3. Add the follow-up, "make it spicier", as another user message.
4. Send the entire conversation history to Claude.

After step three, Amara's list holds three entries: the request, the recipe and the follow-up. All three go out together in step four, which is how Claude learns which dish to change.